**Claude Code v2.1.329 and new `agents` directories**

Claude Code v2.1.329 is the cutoff version for one cause of filesystem-based subagents not loading. Such subagents are markdown files kept in `.claude/agents/` or `~/.claude/agents/`. On versions before v2.1.329, a session had to be restarted if the `agents` directory was created while that session was already running. On an older version, check this cause when a definition in a freshly created directory never appears.